**Q: Snippet to print just the MCP tool names in an Agent SDK session? TypeScript and Python, please.**

Catch the `system` init message from `query()` in the Claude Agent SDK and keep the names that start with `mcp__`. TypeScript:

```typescript
for await (const message of query({ prompt: "...", options })) {
  if (message.type === "system" && message.subtype === "init") {
    const mcpTools = message.tools.filter((name) => name.startsWith("mcp__"));
    console.log("Available MCP tools:", mcpTools);
  }
}
```

Python checks for `SystemMessage` (imported from `claude_agent_sdk`) and reads the list from `message.data`:

```python
async for message in query(prompt="...", options=options):
    if isinstance(message, SystemMessage) and message.subtype == "init":
        mcp_tools = [t for t in message.data.get("tools", []) if t.startswith("mcp__")]
        print("Available MCP tools:", mcp_tools)
```

In both, `options` holds your MCP server configuration. The output includes servers connected by then and those with a cached tool list; other unconnected servers are absent.